Sherif Mansour, Head of AI at Atlassian, described the scale of his customers' work this way: "Our customers run billions, with a B, of workflows in Jira and Confluence." Anthropic's case study on Atlassian builds on that remark. Because those workflows already exist, it says, the opportunity lies in finding the steps inside them where an AI agent can deflect a ticket, surface a lead, or cut the time a task takes.